Ingrid, a data analyst, built a chart called "artifacts made public this week" by counting `claude_artifact_published` activities from the Compliance API feed (GET `/v1/compliance/activities`). The total looks far too high, and colleagues insist that most of their work is private.

Her chart misreads the activity. For an artifact created outside a chat, `claude_artifact_published` is recorded when the artifact is saved. That includes saves of private artifacts and, for some artifacts, edits to stored content that make no new version. Only for a chat-created artifact does it mark the action that made it publicly viewable.

Relabeling the chart "number of saves" would be inexact too. Those content edits, and automatic saves made while a person keeps editing, may be recorded periodically for that person rather than once per save. Changes to who has access appear separately as `claude_artifact_sharing_updated`.